**Building a tool in Claude that works with Slack, Asana, or Google Calendar**

Suppose you want a small tool that reads from Google Calendar and writes to Asana or Slack. In Claude, you get this by building an artifact (a dashboard, document, or interactive tool Claude makes for you) and letting it connect to your apps. The artifact reaches the apps already connected to Claude, and custom connectors you've configured work too. You need a Pro, Max, Ultra, Team, or Enterprise plan, since Free lacks the feature, and it runs on Claude's web and desktop versions.